Yuki's team has moved its recipe app's API to GraphQL. She wants the automated security review on pull requests to watch for mistakes peculiar to that technology, and she is looking for a model to follow.

The documentation for the Claude Code Security Reviewer Action, a GitHub Action that uses Claude to analyze code changes, shows exactly this as its technology-specific example of a custom category, an extra group of checks added to the default scan:

```
**GraphQL Security:**
- Query depth attacks allowing unbounded recursion
- Field-level authorization bypass
- Introspection data leakage in production
```

The category names three checks: query depth attacks that allow unbounded recursion, authorization bypass at the level of individual fields, and introspection data leaking in production. Yuki can put this block in a text file such as `.github/custom-security-categories.txt` and pass that path to the `custom-security-scan-instructions` input. The default categories are still checked alongside it.